The optional `summary.json` describes a variant (one version of a Claude app, in `baseline` or `v<N>`) to the claude-api skill's eval report builder. Its shape has four keys:

```
{"description", "label", "target": "system_prompt"|"skill"|"tools"|"code", "suspicious"}
```

The `target` key accepts one of `"system_prompt"`, `"skill"`, `"tools"` or `"code"`. When a variant directory has no `summary.json`, the report falls back to the first line of `change.md`, the file that says what changed and why.